Someone hoping to pitch a product or market a particular vendor's offering to enterprise users of the Model Context Protocol (MCP) will find one community forum closed to that purpose. People there are expected to bring their deployment experience and their requirements as practitioners, leaving commercial promotion aside, and all sessions stay on the protocol and neutral between vendors. That forum is the MCP Enterprise Interest Group, also called the Enterprise IG.